**Q: Do I have to type out the CSV of samples by hand, or can the nextflow-development skill build it?**

It can build it. The `nextflow-development` skill in Anthropic's Bio-Research plugin generates the samplesheet, the CSV that lists input files for an nf-core pipeline, in Step 4:

```bash
python scripts/generate_samplesheet.py /path/to/data <pipeline> -o samplesheet.csv
```

The script discovers FASTQ, BAM and CRAM files, pairs R1 and R2 reads, infers sample metadata and validates the result before writing it. For the `sarek` pipeline, it prompts for tumor/normal status if that status was not auto-detected.

If you already have a samplesheet, the same script can check it:

```bash
python scripts/generate_samplesheet.py --validate samplesheet.csv <pipeline>
```